Quarter end is approaching, and Oskar, who manages a team selling solar installations, suspects that several deals have stopped moving. His usual method is to open each deal in the customer relationship management (CRM) system and work out from the dates how long it has sat still.

Claude Tag can answer this as a single question. It is Claude added to a channel as @Claude, and with the CRM connected to that channel, it can query the CRM for the deals at a given stage and for how long each has been there. Oskar writes in his sales channel: "@Claude which deals are at Proposal, and how long has each been at that stage?" He uses "Proposal" because his CRM gives the stage that name.